Two partners at a catering company are about to hire an event coordinator and can't settle on which qualities the interviews should test. One keeps saying "good attitude," and the other wants something more specific. The job-post-builder skill in Anthropic's small-business plugin has an interview guide reference that lists six typical competency areas to cover:

- Communication and stakeholder management
- Problem-solving and analytical thinking
- Ownership and accountability
- Collaboration and influence
- Domain/technical skills
- Adaptability and learning

The reference says to adapt the list to the role, so the partners should fit it to what an event coordinator does. Each competency they keep gets its own entry in the guide's question bank, with 4–6 behavioral questions and 2–3 follow-up probes.